Counting tokens for a request that includes an output schema works differently on the two token-counting methods of the `anthropic` Python SDK 1.x. The non-beta `messages.count_tokens()` accepts a class through `output_format=SomeModel`. The beta method never supported the class form, and its dict form was removed in 1.x along with the parameter itself. A schema for `beta.messages.count_tokens()` is therefore supplied as `output_config={"format": {...}}`.